After tidying her home folder, a statistician suspects she deleted some plugin files. She would rather learn that at once than hours into a proof attempt.

The `/math-proof:siege` skill in the math-proof plugin for Claude Code checks this before its Setup steps. It runs its bookkeeping script, ledger.py, once with no further arguments:

```
python3 ${CLAUDE_SKILL_DIR}/scripts/ledger.py
```

The expected output is a line beginning "usage:". If Python runs but says it cannot open the script file, the skill treats the path as wrong, not Python. Claude resolves the path again by the fallbacks (`${CLAUDE_PLUGIN_ROOT}/skills/siege/scripts/ledger.py`, then a Glob under ~/.claude) and runs it once more. If no ledger.py can be found, Claude tells her the plugin's files are not where expected, that she should reinstall math-proof from `/plugin`, and stops.